"Treating the CSV path as a downgrade" is one of the gotchas listed by the ad-manager skill in Anthropic's Small Business plugin. The CSV path means working from a file that the owner exports from their ads platform when no ad connector is linked to the account. The skill's reasoning is that most owners will not have an ad connector, so an export path that feels like an apology leaves the skill broken for the majority of the people using it.